**I use Xero, Zapier and HubSpot and want to catch their sessions. What dates did Anthropic give for the Claude for Small Business partner webinars?**

HubSpot was set for Oct. 20, Zapier for Oct. 22, and Xero for Oct. 27. The full schedule Anthropic announced for these free, live webinars on each partner's Claude connector was: Notion (Sept. 25), RingCentral (Oct. 1), Zoom (Oct. 8), monday.com (Oct. 12), Expensify (Oct. 13), Apollo (Oct. 15), HubSpot (Oct. 20), Gusto (Oct. 21), Zapier (Oct. 22), Xero (Oct. 27), Clay (Oct. 28), TikTok (Oct. 29), Alignable (Nov. 5), and Atlassian (Nov. 17). Anthropic said it would add more sessions in the coming weeks.